**I assumed the initiating-coverage skill makes every retail model track store counts. True even for an online seller?**

No. In Task 2 (Financial Modeling) of the initiating-coverage skill, part of Anthropic's anthropics/financial-services repository, store count and comp store growth (growth at comparable stores) are listed for e-commerce/retail companies only "if applicable". The other special considerations for this type of company carry no such condition. They are revenue by product category and channel, inventory turns and working capital, fulfillment costs, and customer acquisition.